**Decision guide: what to check in an offer letter under hiring-review Step 5**

Step 5 of the hiring-review skill in Anthropic's employment-legal plugin tells Claude how to read an offer letter. The path depends on the jurisdiction where the person will work.

**Is the jurisdiction in the US?** Only then does Claude check for at-will language. The skill describes at-will employment as a US-only concept under which either side can end the job without cause or notice, statutory exceptions aside. It is the default in most states, and letters often state it to defeat implied-contract arguments. Claude confirms that the language is present and is not undermined elsewhere in the letter.

**Is the state Montana?** According to the skill, Montana is not at-will, because its Wrongful Discharge from Employment Act requires cause for termination once probation is over.

**Is the jurisdiction outside the US?** Claude looks at different items: the notice period and whether it meets the statutory minimum, the written-statement particulars that the jurisdiction requires, the probation terms and their compliance with local rules, and any mandatory clauses specific to that jurisdiction. The skill tells Claude never to recommend adding at-will language to such a letter. Its reasons are that the language is legally meaningless there, can conflict with mandatory statutory terms, and signals to the employee's lawyer that the employer didn't understand the jurisdiction.

**On either path**, the rest of the checklist applies:

- Contingencies are clear: background check, reference, and I-9 if US or right-to-work verification for the applicable jurisdiction.
- Start date, title, salary and reporting structure are stated.
- Equity terms, if any, are consistent with the plan.
- An integration clause makes the letter the whole deal.